**Watching the list of cost codes**

Controller Dmitri's construction firm labels its Claude projects with cost codes. His monthly reconciliation breaks whenever a code is added or retired and nobody tells him.

The label is a tag key for Claude projects, a cost code being one example, and a key can have a list of values that it accepts. Two activity types in the Compliance API feed concern Dmitri. `claude_project_tag_key_created` records the creation of a tag key. `claude_project_tag_key_values_updated` records values being added to the key's list, put back on it, or archived from it. A new code, a revived code and a retired code therefore all arrive under that second type.

```http
GET /v1/compliance/activities?activity_types[]=claude_project_tag_key_created&activity_types[]=claude_project_tag_key_values_updated
```